Eighteen images and three PDFs in one request to Claude add up to 21 on Amazon Bedrock and on Claude Models on Google Cloud (Google managed), where document blocks are tallied along with images. Wherever the request is sent, the tally includes every `image` block, whether it is new, resent from a previous turn, or inside `tool_result` content like a computer use screenshot. A total above 20 puts every image in the request under a stricter per-image dimension limit. The number being crossed is the 20-image threshold.